The email Claude drafts for a seller is not necessarily what a sequence sends. A sequence with no RoomieAI prompts sends its existing content, and Claude is told to say so. Where such prompts exist, only snippets are edited: they fill RoomieAI slots inside the sequence's template, should carry the hook while preserving the admin's prompt and voice, and remain on the contact, where later enrollments use them as well. To reconcile the messages, the compose-outreach skill in the Common Room plugin fetches drafts with `commonroom_get_message_drafts`, which takes up to 10 contacts per call.